Five known problems can distort a small business cash forecast: a confidence band formula that fails at zero mean payment lag, fixed costs buried in one-off accounts payable entries, inconsistent CSV headers, PayPal settlement lag that varies, and already-collected invoices in QuickBooks accounts receivable aging. Anthropic documents these edge cases and connector failure modes in `small-business/skills/cash-flow-snapshot/reference/gotchas.md`. That file is the gotchas reference for cash-flow-snapshot, a skill in the Small Business plugin kept in the anthropics/knowledge-work-plugins repository on GitHub.